Overwriting the existing Kubernetes Secret looked like the quickest move to a robotics startup's engineer, who is pointing Claude's link to the firmware-build dashboard at the right identifier and has a new token in hand.

When correcting a Claude Enterprise MCP tunnel's ID on Helm, the connect token goes into a new Secret instead. First, the engineer records the old Secret's name from `tunnel.connectTokenSecret`. Then this command creates a Secret named `tunnel-connect-` plus a timestamp, with the token under the key `connect-token`:

```bash
(
  printf 'Connect token: '; read -rs TOKEN; echo
  [ -n "$TOKEN" ] && printf %s "$TOKEN" |
    kubectl -n mcp-tunnel create secret generic "tunnel-connect-$(date +%Y%m%d%H%M)" \
      --from-file=connect-token=/dev/stdin
)
```

`kubectl` prints the new name, and the engineer sets `tunnel.connectTokenSecret` to it. With another install name, that name replaces `mcp-tunnel`. None of this is needed if the install's connect token is already on the correct tunnel's page.